**Q: First draft of my Claude prompt is done. What are my choices now?**

You typically have three:

1. Test the prompt once and decide that it is good enough.
2. Test it a few times and tweak it to handle a corner case or two.
3. Run it through an evaluation pipeline, meaning automated testing that scores the prompt, and then iterate on it based on objective data.

The first choice carries a significant risk of breaking in production. The second is better but still leaves you exposed to user behavior you haven't considered. The third takes more work and cost upfront and gives much more confidence that the prompt is reliable.